**Someone on call has the gateway cert and approves a rule by hand. Does openshell-policy notice?**

It does, though not at once. In the openshell-policy design in anthropics/claude-quickstarts, the control against a person who uses the NVIDIA OpenShell gateway certificate to approve a rule manually is `verify-sandbox`, which proves the policy the gateway reports for a sandbox. That check comes at the session's next work item. Between the manual approval and that next work item, the rule is live in the sandbox, and the threat model records this as a gap.